An astronomy club's stargazing planner lets Claude search the web for meteor shower dates and read the club's cloud sensor through a function. The developer attaches a reminder, "Keep it brief", beneath the sensor reading, and the Claude Messages API rejects the request.

Claude called `web_search`, a server tool, together with a client tool that the app runs, so the search was still waiting when the `tool_use` response arrived. Content placed after the `tool_result` blocks ends Claude's turn while that search is pending, which produces a 400 `invalid_request_error`. For web search, the message includes ``was found without a corresponding `web_search_tool_result` block``, and other server tools put different names there. With programmatic tool calling, the same mistake yields `only tool_result blocks are allowed`.

Removing the reminder fixes it, leaving a user message of `tool_result` blocks alone. Requests that enable Resumable Messages (beta) follow that feature's steps for `tool_use` instead.